**Q: Who gets access to a custom skill once I upload it through the Claude API? I'm new to this and not sure what scope it lives in.**

The scope is the workspace. Custom skills, the expertise packages you create to teach Claude your organization's workflows, are workspace-specific, and the Claude Cookbook lists this as how access to them is controlled.

You can see that scope in the Cookbook's Python notebook on building custom skills: its inventory report counts the custom skills in the workspace, including ones the notebook did not create. In practice, decide which workspace a skill belongs in before uploading it, and take care when cleaning up, because that workspace may hold other skills besides yours.